# Questions and answers: permission rules in Claude Code's Code Mode

Code Mode is experimental and off by default. Claude writes JavaScript that makes tool calls, and the `REPL` tool runs it.

**What name do rules use for a call made from code?**
The tool's usual name. Write `deny` rules, `ask` rules, and `PreToolUse` hooks for `Bash`, an MCP tool's name, and so on.

**Will I be prompted outside auto mode?**
In the other permission modes, every tool call in the code that would prompt you in that mode does so.

**Can one command prompt me in auto or `bypassPermissions` mode?**
Yes. Put `{"permissions": {"ask": ["Bash(git push *)"]}}` in `~/.claude/settings.json` to be asked about commands starting with `git push`, in the forms that the rule matches. Verify it by asking for `git push origin main` in a new auto mode session, in a repository without a remote.

**Can I approve the whole piece of code first?**
Save `{"permissions": {"ask": ["REPL"]}}` in the same file. Because the prompt omits the code, read it by pressing `Ctrl+O`, expanding the **Code** row, and pressing `Ctrl+O` again. From the main conversation, that view doesn't show a subagent's code. Approving in auto mode starts code that the classifier, which reviews code in that mode, would have blocked, and its project edits and read-only commands run without prompts.

**Does a Bash `deny` rule stop every form of a command?**
No. Bash rules match command text, so Claude can run a denied command in an unmatched form, with or without Code Mode. Use sandboxing for limits that are independent of command text.